Fund administration and finance operations work includes reconciling the general ledger (GL), tracing reconciliation breaks, preparing accruals and roll-forwards, writing variance commentary and tying statements out to net asset value (NAV). For these six tasks, the Claude plugin marketplace lists a plugin named Fund Admin, whose page is claude.com/marketplace/plugins/fund-admin.